A management consultant has ten minutes to explain to a client's executives how the use of autonomous AI is changing, and she wants a simple frame. Anthropic's The 2026 State of AI Agents Report offers one, drawn from its late-2025 survey with Material of over 500 US technical leaders. It describes AI agents, systems that reason, decide and act autonomously, as a technology in transition along three lines. The first runs from task automation to strategic impact. The second runs from single-function pilots to cross-functional deployment. The third runs from incremental efficiency to fundamental shifts in how work gets done. She can present the three pairs as Anthropic's characterization of what emerged from the survey, with each pair giving a starting point and a direction of travel.